**Decision Guide: What to Reuse from Zoom's Virtual Agent Samples**

When the virtual-agent skill of the partner-built Zoom plugin for Claude validated Zoom's Android and iOS sample repositories, it sorted its findings into confirmed relevant patterns and a list of contradictions and caveats. The questions below apply that sorting to code a developer may meet in the samples.

*Is it the logic that decides when to register the native bridge?* The native bridge connects JavaScript to the app's native code. Waiting for the `zoomCampaignSdk:ready` event before registering it is a confirmed pattern.

*Does it deal with a support handoff?* Forwarding the `support_handoff` event out of JavaScript and into native code is also on the confirmed list.

*Does it govern where a link opens?* The validation confirmed a WebView URL policy divided between browsing inside the app and using the system browser.

*Is it the following command?*

```
{"cmd":"openURL","value":"..."}
```

This is the legacy command contract. The samples continue to document it while labelling it deprecated, and the validation raises that contradiction as a caveat. Its presence in a sample does not make it current.

*Is it a class name or product name?* Sample classes say "LiveSDK" and "Virtual Assistant", but the docs use "Virtual Agent". According to the validation, the sample repositories serve as implementation patterns and are not the canonical source for naming.